**Self-hosted Claude Code environment: "The runner doesn't allow a setting in…". What should I be reading up on?**

Look at two topics: the `--confine-repo-settings` flag and repository-committed permission rules, meaning permission rules that are committed to the repository.

In a Claude Code self-hosted environment, two messages point to that same pair of topics:

- `The runner doesn't allow a setting in`
- `The runner can't read`

If someone on your team reports the second message instead of the first, send them to the same places. Read the Claude Code documentation for `--confine-repo-settings` together with its coverage of repository-committed permission rules, since both are relevant to either message.